The expiry time of a Claude Enterprise invitation is decided by the server, so an integration reads it from the Admin API response, in `expires_at`. That response also reports when the invitation went out (`invited_at`), whom it went to (`email`), the `role`, any groups in `rbac_group_ids`, and the current `status`. A brand-new invitation shows `"pending"` there and has `accepted_at` set to `null`. All of these fields belong to the object with `type: "invite"`, whose `id` has the prefix `invite_`.

```json
{
  "type": "invite",
  "id": "invite_01QrStUvWxYzAbCdEfGhIj",
  "email": "newhire@example.com",
  "role": "managed",
  "invited_at": "2026-07-06T16:20:11Z",
  "expires_at": "2026-07-27T16:20:11Z",
  "accepted_at": null,
  "status": "pending",
  "rbac_group_ids": ["rbac_group_01UvWxYzAbCdEfGhIjKlMn"]
}
```